**The Agent SDK's bundled Claude Code binary in a container image**

The bundled binary is the copy of the Claude Code CLI that ships with the Claude Agent SDK. When it fails to launch inside a container image, the usual cause is that it doesn't match the container's architecture or libc, or that it lost its execute permission during the image build. Two fixes apply in either SDK language. Reinstall the SDK as part of the image build so the bundled binary matches the container's platform, or rebuild the image for the architecture it runs on.